# Pairing session: reading the proxy log on a newly added MCP tunnel install

Mei and Daud are finishing another Docker Compose install of their organization's existing Claude Enterprise MCP tunnel. A member has just made a tool call through the connector `https://docs.abc123.tunnel.anthropic.com/mcp`.

**Daud:** The original install logged `request completed` with `200`. Can we call it done?

**Mei:** That tells us about the original install. The one we added counts as verified when its own proxy, `mcp-proxy`, logs `request completed` with `200` or `202`. We keep repeating the tool call until that shows up here.

**Daud:** All right, the member called it again. The new install has several lines now. Which is ours?

**Mei:** Look at `request_host`. We want the line holding the connector's hostname, `docs.abc123.tunnel.anthropic.com`. Lines with other hostnames aren't for this connector.

**Daud:** Found it. The `status` is `500`. Is that number from Anthropic?

**Mei:** It's what our MCP server answered. The `status` field on these lines carries the server's response.

**Daud:** The server replied, so does that pass?

**Mei:** It fails. For the tool call, only `200` and `202` pass. A `401` is harmless when it comes before the member signs in, but our member is signed in and this is `500`. Any other status on the call's line means we have to find where the request failed.

**Daud:** And if the call had left no line at all?

**Mei:** With several installs we'd read the log on each. A call with no `request completed` line is the other failure case, and it leads to the same work of locating where the request failed.